Giving up dynamic filtering, in which Claude runs code over fetched content, is the workaround for a default ineligibility in Claude Platform's web fetch tool. Versions `web_fetch_20260209` and later sit outside Legacy ZDR and EFS ZDR by default owing to that filtering, even though web fetch overall is eligible for Zero Data Retention (ZDR), subject to restrictions on Covered Models. The switch is `"allowed_callers": ["direct"]` in the tool definition, shown in Python:

```python
tools=[{"type": "web_fetch_20260209", "name": "web_fetch", "allowed_callers": ["direct"]}]
```